An on-call engineer, Sofia, gets a report that a Claude Code session's tests died overnight. She suspects the process cap, but the last few minutes of system logs show nothing unusual.

On a runner in a Claude Code self-hosted environment (public beta on Team and Enterprise plans), reaching `pids.max`, the cgroup's process and thread limit, leaves a trace in the host's kernel log. She can search it, for example with `dmesg`:

```bash
dmesg | grep "cgroup: fork rejected by pids controller in"
```

A matching line includes the path of the cgroup involved. The kernel writes this message only the first time it refuses a process or thread in that cgroup, so later refusals add nothing new. That is why the recent entries were empty, and why she needs to search the entire log rather than its tail.